One rename in the 0.x to 1.x upgrade of the `anthropic` Python SDK affects code that uses the `anthropic.lib.tools.agent_toolset` module. Any file that mentions `READ_MAX_BYTES` needs editing, in its import statement and wherever else the name appears, since 1.x no longer provides it. Nothing moves to a different module. Each occurrence becomes `DEFAULT_MAX_FILE_BYTES`.

```python
from anthropic.lib.tools.agent_toolset import DEFAULT_MAX_FILE_BYTES
```